**What do the font colors mean in a model built with the lbo-model skill?**

The colors show where each number comes from. In the formatting convention that Anthropic's lbo-model skill checks (the skill lives in the model-builder plugin of the financial-services repository), hardcoded inputs are blue (0000FF) and calculated formulas are black (000000). Links to cells on the same tab are purple (800080), while links to another tab are green (008000).

The same part of the checklist requires all numbers to be right-aligned and appropriate number formats to be applied throughout. No cell may show an error value such as #REF!, #DIV/0!, #VALUE! or #NAME?.